**Does the Zoom plugin for Claude have a list of which OAuth scope each Zoom API call needs?**

It does. The Zoom plugin, a partner-built Claude plugin in Anthropic's knowledge-work-plugins GitHub repository, carries a granular OAuth scopes reference inside its oauth skill, at `skills/oauth/references/granular-scopes.md`. The file is a set of tables that pair each Zoom API endpoint, such as "Create a meeting", with the granular scopes listed for it, such as `meeting:write:meeting`. It names Zoom's own developer documentation as its source: developers.zoom.us/docs/integrations/oauth-scopes-granular. The tables are grouped under product headings such as Conference Room Connector (CRC) and Zoom Meeting, and each heading is divided into smaller groups of endpoints.